User profile IDs can be sent on Claude requests by a company that hasn't accepted the terms for offering zero data retention (ZDR) to its end customers. Creating the user profiles is equally independent of those terms. The terms matter when you want to offer ZDR in promptable offerings, where you must accept them and check which end customers are eligible. Having a user profile doesn't make an end customer eligible.